**How do I see what work is sitting in one of my environments through the Claude API?**

Call the List Work Items endpoint, which belongs to the Claude API's beta surface. It is a GET request to `/v1/environments/{environment_id}/work`, and it returns the work items that belong to the environment you name. The only path parameter is `environment_id`, a string that you put directly into the URL.

```
GET /v1/environments/{environment_id}/work
```

Authentication differs from what you may be used to: this endpoint takes the environment key as a bearer token and refuses a Claude API key. If you run on Claude Platform on AWS or on Claude Models on Google Cloud (Anthropic managed), you authenticate with that platform's own credentials instead.